**A login error routed by its primary concern**

An "invalid password" error could look like a technical fault, yet the person reporting it mainly wants access restored. That was the reasoning recorded for an urgent login ticket in one published run of a support routing demo: technical aspects might be involved, but regaining access came first. The ticket therefore went to the "account" route instead of "technical". This case is the first ticket in the sample output of the Python routing example in "Basic workflows", a Claude Cookbook recipe dated December 19, 2024, whose code demonstrates concepts and is not meant for production.